The workflow of the `search` skill in Anthropic's enterprise-search plugin begins with six numbered steps for Claude. First it checks which sources are available, meaning the connected tools such as chat or email. Second it parses the user's query, and third it decomposes that query into sub-queries. The fourth step executes the searches in parallel, the fifth ranks and deduplicates the results, and the sixth presents unified results to the user.